**Asked by a tech lead:** I'm auditing our review prompts ahead of a Claude Sonnet 5 migration. Which wording should raise a flag?

**Answer:** Search for language that tells the reviewer to hold back. Three examples:

- "only report high-severity issues"
- "be conservative"
- "don't nitpick"

Claude Sonnet 5 might follow instructions like these more faithfully than earlier models did. The effect is subtle: the depth of investigation can stay the same while fewer investigations become reported findings, with lower-severity bugs affected most. If you want those bugs surfaced, ask for coverage at the finding step. If you want the model to filter in a single pass, replace the vague wording with a concrete description of what counts as reportable.